**How `cwd` patterns are matched**

In a Claude Code plugin's `marketplace.json` entry, `relevance.signals.cwd` lists glob patterns that make Claude Code suggest the plugin based on the session's working directory. Each pattern is tested against that directory written as an absolute path. If the session is inside a git repository, the pattern gets a second test, against the directory's path relative to the repository root. Matching ignores letter case and normalizes path separators to forward slashes.